**Finding out why Claude stopped reading untagged Slack messages**

Claude can stop reading the untagged messages in a Slack channel, and an @-mention makes it start again. To learn whether that has happened and why, a channel member can send a Claude Tag command, which began reporting all of this with the Claude Code 2.1.292 release on October 6, 2026. The command to post in the channel is:

```
@Claude !status
```